The `updated_at` field of a Claude Duet session can stay fixed while the session gains messages. An export built on the Compliance API remote session endpoints (Claude Enterprise only, with Claude Duet in beta) will miss those messages if it refetches only when that value moves. The transcript should instead be requested periodically from the messages endpoint, as in this cURL call:

```bash
curl --fail-with-body -sS \
  "https://api.anthropic.com/v1/compliance/apps/sessions/remote/cse_01WpQrStUvXyZaBcDeFgHjK6/messages" \
  -H "x-api-key: $ANTHROPIC_COMPLIANCE_ACCESS_KEY" \
  -H "anthropic-version: 2026-10-21"
```